Four permissions are the minimum for an ElevenLabs key that will run Anthropic's example voice assistant. Two cover the speech APIs, namely speech to text and text to speech. The other two are read access on voices and read access on models. This requirement comes from the setup instructions of the ElevenLabs <> Claude cookbook in the claude-cookbooks GitHub repository, which ask for the permissions at the time the API key is created.